# Mock retrospective: three shortcuts in an EFS bucket move

This training scenario concerns Enterprise Frontier Safeguards (EFS, in beta) with customer-owned storage, where Anthropic writes a workspace's Sealed Safety Data to an Amazon S3 bucket that the customer owns. An operations engineer, Lena, drafted a fast plan for moving to a new bucket. The review rejected three parts of it.

**Shortcut 1: edit the CloudFormation stack so that it names the new bucket.** Updating the existing stack this way costs Anthropic its access to the old bucket, which still holds data. The new bucket gets a stack of its own. A Terraform team would give it a folder of its own.

**Shortcut 2: clear the old bucket from each workspace in the morning, and select the new one after lunch.** In that gap, new Sealed Safety Data can go to Anthropic-managed storage. The new bucket has to be selected while the old one is still set on the workspace.

**Shortcut 3: tear down the old bucket as soon as objects appear in the new one.** The move isn't immediate. Objects in the new bucket don't show that writes to the old bucket have stopped, because new Sealed Safety Data can still land there for a while. Removing the old bucket, or Anthropic's access to it, too early can lose new data.

**The plan that was approved**

1. Create and connect the new bucket.
2. In every workspace that uses the old bucket, select the new one in the Claude Console and save.

The old bucket and its IAM roles stay untouched throughout. One question remained for Lena: if the organization is on Claude Platform on AWS, she asks the Anthropic account team before changing the bucket at all.